A browser automation company runs agents on several Claude generations and wants faster models to take planning help from stronger ones. Its platform engineer needs to know which model IDs are candidates.

The advisor tool (beta, header `advisor-tool-2026-03-01`) lets an executor model consult a higher-intelligence advisor model. Its supported models are:

- Fable: `claude-fable-5-2`, `claude-fable-5-1`, `claude-fable-5`
- Mythos: `claude-mythos-5-2`, `claude-mythos-5-1`, `claude-mythos-5`, `claude-mythos-preview`
- Opus: `claude-opus-5-6`, `claude-opus-5-5`, `claude-opus-5`, `claude-opus-4-8`, `claude-opus-4-7`, `claude-opus-4-6`
- Sonnet: `claude-sonnet-5-6`, `claude-sonnet-5-5`, `claude-sonnet-5`, `claude-sonnet-4-6`
- Haiku: `claude-haiku-5-5`, `claude-haiku-4-5-20251001`

Appearing on this list is not enough for a given combination, because the executor and the advisor must also form a valid pair. One such pairing in the Messages API has `claude-sonnet-5` as the request's top-level `model` and `claude-opus-5-6` as the `model` of the `advisor_20260301` tool.